# How to Turn On and Fund Usage Credits in Claude (Pro, Max, Ultra)

Usage credits pay for Claude usage beyond the limits included in a Pro, Max, or Ultra plan. Setup involves switching the feature on, choosing a spend limit, and buying a balance.

1. In your Claude account, open **Settings > Usage** (claude.ai/settings/usage).
2. Find the **Usage credits** section and click its toggle.
3. Add a payment method if your account doesn't have one configured.
4. Configure your spending preferences.
5. Click "Adjust limit" to set a monthly spend limit, which is the most you are willing to spend on usage credits each month. If you want no spending restrictions, select "Set to unlimited."
6. Buy a balance. Turning on the toggle is not enough, because usage beyond your plan's limits is covered by purchased credits. Click "Buy usage credits," pick an amount, and click "Continue." Check the expiration date, which appears before you confirm.
7. Optionally, enable auto-reload. It makes a purchase automatically whenever your balance falls below a threshold that you set.

Usage alerts add a further control: they notify you as you approach your usage credit limits.

## Doing this from a phone

The Claude mobile apps let you buy usage credits and set a spend limit where in-app purchases are available. Step 7 is the exception. Auto-reload is only available on the web, so use Claude on the web for that step.